When an operation on an MCP server runs for a long time, the server should report how far along it is by emitting progress notifications. This advice comes from `apps-sdk-messages.md`, a reference file in the `build-mcp-app` skill of Anthropic's `mcp-server-dev` plugin. The exchange has two halves. First, the client includes a token in the `_meta` of its request. Then the server sends its notifications against that same token. That token is named `progressToken`.